**Last time I tried, hook messages for `Setup` hooks all landed in a clump after the hook finished, so I gave up on a progress display. That's just how the TypeScript Agent SDK works, right?**

That was true only for a range of releases. Claude Code v2.1.169 through v2.1.203 delivered `SDKHookStartedMessage`, `SDKHookProgressMessage` and `SDKHookResponseMessage` as a single batch after a `SessionStart` or `Setup` hook had completed. Version 2.1.204 restored live delivery, so these messages now reach the stream immediately, while the hook is still running.

The SDK's patch number tracks the bundled Claude Code version, so Agent SDK v0.3.204 or later gets you the live behavior. In a session started with `startup()`, the messages arrive once you call `.query()` and iterate the result.